**SSH sessions behind several jump hosts**

SSH sessions in the Code part of Claude Desktop, on Mac and Linux, got new reconnect behavior in v5.1231.0 (2026-11-10) for connections that pass through several jump hosts. After a jump host had asked the user for a password or code in this version, a dropped session stopped redialing that host over and over. The session instead retried rarely and told the user to sign in.